The calendar tool that a sales consultant wrote for himself displays his Zoom meetings, and now he wants it to reschedule and cancel them too. He needs to know which permission covers that.

Zoom calls these permissions OAuth scopes. The scopes reference in the Zoom plugin, a partner-built Claude plugin in anthropics/knowledge-work-plugins, lists three for meetings. `meeting:read` views meeting details. `meeting:write` creates, updates and deletes meetings. `meeting:master` gives full meeting access.

Since rescheduling is an update and cancelling removes the meeting, `meeting:write` is the scope that fits. The unsuffixed form reaches only the current user's data, which is all he needs. Each scope also has an admin version covering all users in the account: `meeting:read:admin`, `meeting:write:admin` and `meeting:master:admin`.